**My follow-up goes out three minutes after Claude's long response finishes, well under five, yet it misses the cache. Doesn't the clock start when the response ends?**

It starts earlier. In Claude API prompt caching, the lifetime is measured from the start of the request that writes or reads the entry, not from the end of its response. Generation time counts against it, so your window for a follow-up is the lifetime minus the time spent generating.

Suppose the response takes three minutes under the default 5-minute lifetime. That leaves two minutes, and a request sent three minutes after completion begins past the minimum lifetime. When long responses mean the next request might start after the lifetime elapses, use the 1-hour cache TTL (time to live).